**Adaptive thinking replaces `budget_tokens` from the 4.6 models onward**

Adaptive thinking, requested as `"thinking": {"type": "adaptive"}` in the Claude Messages API, is the mode to use on Claude Fable and Mythos 5/5.1/5.2, Claude Opus 4.6+ and Claude Sonnet 4.6+. It takes the place of `budget_tokens`, the thinking-budget parameter. That parameter is deprecated on Opus 4.6 and Sonnet 4.6. It is removed on Fable and Mythos 5/5.1/5.2, Opus 4.7+ and Sonnet 5+, where sending it returns a 400.